**Worked example: announcing a planning meeting with `draft-announcement`**

Suppose a user runs the `draft-announcement` command from the partner-built Slack plugin (in the GitHub repository anthropics/knowledge-work-plugins) with this context: "Tell the design team that the planning meeting has moved to Thursday and that they should add agenda items."

The command's instructions start with five clarifying questions and say to skip those that the context already answers. Here the target audience (the design team), the key message and call to action (the meeting moved, add agenda items) and the date to highlight (Thursday) are all clear. Two questions remain: which channel to post in, and whether the tone should be formal, casual or urgent. The user names a channel and chooses casual.

A draft that follows the command's formatting guidance could read:

```
:mega: *The planning meeting has moved to Thursday*

:calendar: Design team, we now meet on Thursday. _The topics are up to you._

> :point_right: Add your agenda items before we meet.
```

The markup is mrkdwn, Slack's message syntax. The headline sits between single asterisks, since the command specifies `*bold*` and not `**bold**`. Secondary emphasis uses the `_italic_` form, and `>` sets the request apart as a callout. The three emoji match the command's examples, with `:mega:` for the announcement, `:calendar:` for the date and `:point_right:` for the action item, and they are kept few because the command wants them used sparingly to help readers scan.

Claude is then told to show this text to the user for review and to offer changes to tone, length or formatting. Only after the user approves does it create the draft in Slack.